Manual mode in Claude Code makes Claude ask before it changes a file or runs most commands. There are two ways to turn it on: pressing Shift+Tab until the status bar shows "manual mode on," or choosing "Manual" in Claude Desktop's mode selector. New terminal and VS Code sessions do not begin in manual mode; they start in auto mode, where Claude works without routine prompts.